**LLM-based grading and human evaluation side by side**

LLM-based grading and human evaluation are two ways to judge the quality of Claude's legal summaries. The first has a large language model (LLM) such as Claude score each summary against a rubric, which can be tailored to specific needs and can assess factors such as accuracy, completeness and coherence. The second relies on legal experts. Because expert review is expensive and time-consuming at scale, it is often done on a few summaries as a validation check before deploying to production.